**Which SDK calls do I actually need for a long-running tool loop on Managed Agents in Python?**

*I'm about to write a client that answers custom tool calls for a Claude Managed Agents session. Which client and methods should it be built on?*

Anthropic's reference custom tool loop for Python uses the async client with extra retries and works through the beta `sessions` namespace. It needs Python 3.11 or later and `anthropic` 2.19.0 or later.

```python
from anthropic import AsyncAnthropic

sessions = AsyncAnthropic(max_retries=10).beta.sessions
```

Four calls cover everything the loop does. `sessions.events.send(session.id, events=[event])` posts confirmations and tool results. `sessions.events.stream(session.id)` opens the live event feed. `sessions.events.list(session.id)` reads the session's event history, and `sessions.retrieve(session.id)` returns the session so you can check its `status`. Here `session` is a session you created beforehand.